"Manage edits" lets you review what a memory import stored in Claude's legacy memory experience, the older version that a small number of Team and Enterprise organizations still use. After you submit text exported from another AI provider, Claude extracts key information from it and stores that information as individual memory edits. Clicking "Manage edits" shows those edits. Memory imports are experimental and in active development, and Claude may not always successfully incorporate the imported memories.